**runTool: dispatching on the tool name**

`runTool` is an example of the dispatch function that a developer writes for a manual Claude API tool-use loop with several tools. It receives the name and input from Claude's `tool_use` block and switches on the name to call the matching application function, here `getWeather` or `getForecast`. Supporting a third tool takes two edits: a new definition in the `tools` array sent with the request, and a new `case`.

```typescript
function runTool(name, input) {
  switch (name) {
    case "get_weather":
      return getWeather(input.city);
    case "get_forecast":
      return getForecast(input.city);
  }
}
```